A support engineer at an online bike shop pastes an identifier from an alert into the team's session lookup page and finds nothing. The alert came from a notice about the shop's repair-advice agent, and the value begins with `whe_`.

That value names the notification event, not the agent's session. Claude Managed Agents webhook payloads carry both kinds of identifier, and their appearance tells them apart. The top-level `id` is the event ID and is prefixed `whe_`, as in `whe_9d5c1f7e...`. The session ID is in `data.session_id` and looks like `session_01XYZ...`.

The alert should print the session ID, since that is what a lookup needs. In the Python SDK, where `event` is the result of `client.beta.webhooks.unwrap()`:

```python
session = client.beta.sessions.retrieve(event.data.session_id)
```

The `whe_` value has a different job. It stays the same across retries of one event, so it is the key for spotting duplicates.